Once limited retries on a Claude Tag Bundle's repositories have all ended in `503`, stop sending them and look for a lasting cause. For a request that adds a repository, the Anthropic account team can say whether your organization stores data outside the US, and support is the next stop when nothing explains the error. The cause specific to repositories in the Claude Tag API, a beta for Claude Enterprise organizations only, is a GitHub organization in the Bundle whose IP allowlist or other control blocks Claude's GitHub App.